The shell's `export` command is how a Claude API key gets into the `ANTHROPIC_API_KEY` environment variable, which the Anthropic SDK and the `ant` command-line tool read automatically:

```bash
export ANTHROPIC_API_KEY="sk-ant-..."
```

Replace `sk-ant-...` with your key. The setting covers the current shell session only. Making the key present in every new shell, or setting it on Windows, takes separate setup.